**Q: During our Zoom co-browsing sessions the customer gets a validation error and the agent has no idea. I assume the advice is to unmask the field so the agent can see what's wrong?**

A: That isn't the suggested fix. For an agent who can't see validation errors, the Form Completion Assistant use case in the partner-built Zoom plugin suggests adding visual indicators that aren't masked. Masking hides a field's contents from the agent, and the example applies a class to the field's parent element:

```javascript
field.parentElement.classList.add("has-error");
```

The goal is an error signal that remains visible to the agent. On unmasking, the same guide's "Privacy First" practice says to mask by default and unmask only if absolutely necessary.